**Q: New to Claude Code cloud sessions. I thought installs were cached, so why does my SessionStart hook slow down every single start?**

Environment caching benefits setup scripts, not hooks. A setup script runs before Claude Code launches, and if it finishes within roughly five minutes, Anthropic snapshots the filesystem for later sessions. A SessionStart hook runs each time a session starts or resumes, so it adds startup latency every time. Keep it fast by skipping finished work. This fragment of `scripts/install_pkgs.sh` reruns `npm install` only when the hashed files changed or no successful install was recorded:

```bash
cd "$CLAUDE_PROJECT_DIR" || exit 1
hashes=node_modules/.install_pkgs.sha256

if ! sha256sum --check --status "$hashes" 2>/dev/null; then
  rm -f "$hashes"
  if npm install; then
    sha256sum scripts/install_pkgs.sh package.json package-lock.json > "$hashes" || rm -f "$hashes"
  fi
fi
```

If `npm install` reads other files, such as `.npmrc`, add them to the hash-saving command.